**I dispatch Claude's tool calls by hand: find the block, call my function. Anything to verify first?**

Verify the stop reason. Before your code runs a call from a Claude response, confirm that the message stopped with `tool_use`. The presence of a tool call isn't proof that the turn went well: in rare cases output doesn't match its schema, and models later than Claude 5.5 can end such a turn with `schema_enforcement_failed` while it still holds tool calls. The SDK tool runner (beta) normally skips those calls, but once you execute them yourself the guard has to be yours. Inside a Python tool runner loop it looks like this:

```python
for message in runner:
    if message.stop_reason != "tool_use":
        continue
    # safe point to run the call in your own code
```